A budgeting assistant lets people tap any old message and fix it, for instance changing rent from 900 to 950. The app overwrites that message in the stored history and resends the whole conversation, including the model's earlier reasoning. This design dates from Claude Haiku 4.5, and the developer is preparing to adopt Claude Haiku 5.5.

The overwrite conflicts with a breaking change. On Claude Haiku 5.5, changing earlier turns invalidates thinking blocks, the `thinking` content blocks that the model returns alongside its answers.

An app that sends thinking blocks back must keep the conversation append-only: new turns go on the end and existing turns stay exactly as they were. The developer turns each correction into a fresh user turn, such as "Correction: my rent is 950." The original message remains untouched, so no earlier turn changes.